**Write my own tool loop or let the Go SDK do it?**

*Starting a new Claude integration in Go. Which should I default to?*

Default to the tool runner. `BetaToolRunner` is the Anthropic Go SDK's beta helper for automatic tool use loops, and it is recommended over a manual loop. A manual loop is one in which your code calls the Messages API, executes the tools Claude asks for and sends the results back.

Writing that loop yourself fits these situations:

- A tool call needs a person's approval first.
- You want custom logging.
- You need conditional execution.

Async tools also need a manual loop, because the runner doesn't support them, and they follow a loop pattern of their own. Outside those cases, create a runner with `client.Beta.Messages.NewToolRunner`.